**Workspace region in Claude Platform on AWS**

The AWS region of a Claude Platform on AWS workspace determines the address that Claude Desktop on 3P (Claude Desktop configured for third-party inference) calls. It does not determine where inference runs. A workspace in `us-west-2`, for example, gives Claude Desktop an address to call, and that choice alone doesn't fix the location of inference. On Claude 4.6 and later models, inference is kept in the United States by setting the workspace's default inference geography to `us` and allowing only `us`.